An Enterprise Admin API key with `write:ip_allowlist` can replace a Claude organization's IP allowlist through the Admin API (beta), and it continues to work after its creator changes role or leaves. Any credential that can replace the list is high-risk. It can widen the list to admit every IPv4 address. It can also block every system that the allowlist covers apart from its own, which in a Claude Console organization includes production API traffic. Claude Enterprise tools that only read the list should get `read:ip_allowlist` instead.